**Practice settings compared in the commercial-legal cold-start interview**

In Anthropic's claude-for-legal repository, the Commercial Counsel plugin (`commercial-legal`) is configured through a skill named cold-start-interview, which writes a team practice profile. The skill asks for the user's practice setting once and early, so that the escalation questions in Part 3 of the interview branch correctly. The answer goes on a `**Practice setting:**` line in the profile's `## Who we are` section, and it shapes `## Escalation`.

| Setting | What the skill has Claude ask about |
|---|---|
| Solo or small firm, no hierarchy | When the user calls in outside counsel or a colleague for a second opinion |
| Midsize or large firm | The approval chain, billing thresholds, and who signs off above the user |
| In-house | The escalation matrix, who the GC/CLO (general counsel or chief legal officer) is, and when something goes to the business |
| Legal aid or clinic | Who supervises, and when a matter goes up to the supervising attorney |
| Government | The approval chain inside the agency or office |
| None of these | A free-form description of the practice |

In the interview's menu, government, legal aid and clinic share a single option.

The solo branch differs most from the larger settings. There the internal chain is skipped or reframed, escalation means "consult" rather than "route for approval," and the `## Escalation` table lists consult triggers in place of internal approval levels.

The last row covers work such as international arbitration, public international law, amicus-only practice, academic consulting, pro bono panels, tribal court, military justice and maritime law. For these users Claude is told to build the profile from their own account and to flag which template fields were filled, adapted or left empty because they do not apply. The skill's stated reason is that "a profile built from a forced fit is worse than a sparse profile built from what's actually true."